**We have a FISMA Authority to Operate. That alone gets us the government carve-out under Cyber Verification Program Specialized Access, correct?**

Not on its own. For Specialized Access in Anthropic's Cyber Verification Program, the Government Entities provision recognizes a FISMA Authority to Operate only when it comes with an Inspector General assessment. That assessment must be annual, independent, and made against NIST SP 800-53.

With both pieces in place, your entity satisfies the Managed Devices and Malware Protection, Background Checks, and Incident Procedure requirements. If the assessment is missing, the Authority to Operate doesn't qualify under this provision. The other route that the provision accepts is an equivalent national scheme. Whichever route you take, all the remaining security requirements continue to apply.